**`letterSpacing`, `rectRadius` and gradients in `pptxgenjs`**

`letterSpacing` is silently ignored by `pptxgenjs`, and the real option is `charSpacing`, according to the `pptx` skill in Anthropic's anthropics/skills repository. The skill notes two more limits of the library, which it uses for creating new decks. `rectRadius` only works on a `ROUNDED_RECTANGLE` shape and not on `RECTANGLE`. Gradient fills aren't supported at all, and the skill's workaround is to use a gradient image as the background instead.